# How to turn an MCP server that users already run into a managed server in Claude Desktop on 3P

A managed MCP server is a remote (HTTP or SSE) or local (stdio) connector that an administrator deploys to devices running Claude Desktop on 3P. It appears in each user's connector list automatically, and users can't remove it. These steps cover two problems that can arise when the server was previously set up another way.

**1. Write the entry with `transport`.** Add the server to `managedMcpServers`:

```json
[
  {
    "name": "internal-search",
    "transport": "http",
    "url": "https://mcp.example.corp",
    "oauth": true
  }
]
```

Only built-in servers can go without `transport`. All other entries require it.

**2. Translate anything copied from a plugin.** A plugin's `.mcp.json` file uses the field name `type`. Claude Desktop ignores that name in a managed entry, so change it to `transport`.

**3. Check that the server appears.** If it's absent and the app reports a configuration error, reopen the entry and confirm that `transport` is present.

**4. Tell users about name conflicts.** Some users may have their own local server called `internal-search` or something close to it. A matching or similar name makes Claude Desktop leave the user's server unstarted and label it "Replaced by organization’s server".

**5. Let users keep both if they need to.** The user opens the file behind **Edit config** and gives their own server a different name. Because similar names trigger the replacement as well as identical ones, the new name should be clearly distinct from the managed server's name.